`scvi.model.SCVI.view_anndata_setup(adata)` is the call for checking how data has been registered for an scVI model. It is given in the data preparation reference of the scvi-tools skill in Anthropic's Bio-Research plugin, which lives in the GitHub repository anthropics/knowledge-work-plugins. Registration happens earlier, when `setup_anndata()` is run on the AnnData object `adata`, and this call displays the resulting setup.

```python
scvi.model.SCVI.setup_anndata(adata, layer="counts", batch_key="batch")

# For scVI
scvi.model.SCVI.view_anndata_setup(adata)
```